Imagine resuming a Claude Sonnet 5.5 conversation from an account that didn't create it and isn't linked to the one that did. The thinking blocks in that history, which carry the model's earlier reasoning, are dropped. You aren't charged for them, and dropping them causes no failure. A second account-related reason for a drop exists too: the blocks may come from an account that isn't in good standing. Both behaviors are part of preserved thinking, which ties blocks from Claude Sonnet 5.5 and five other Claude models to an account.